The `/draft-response` skill in Anthropic's customer-support plugin carries a "DON'T" list for replies to customers. It rules out corporate jargon and buzzwords such as "synergy", "leverage" and "paradigm shift", deflecting blame to other teams, systems or processes, and passive voice used to avoid ownership, as in "Mistakes were made". It also rules out unnecessary caveats or hedging that undermines confidence and CCing people who don't need to be in the conversation. Exclamation marks are limited to one per email at most, if any.